Define an agent, start a session, exchange events while Claude works as an autonomous agent: that cycle can run on a service and sandboxes in your own cloud account or in your on-premise data center. Newcomers can begin there directly, without first using the service that Anthropic hosts. To get access, contact your Anthropic account team and ask for self-hosted Claude Managed Agents.